Multi-step approvals, content pipelines that run draft → review → publish, data transformation and validation, and compliance checks against multiple criteria are best served by sequential workflows. A single agent is the best fit for a different set of jobs: routine analysis and reporting, code review and basic development tasks, document processing that has clear business rules, and customer service for well-defined product categories. These pairings are Anthropic's recommendations, found in the pattern selection guide of "Building Effective AI Agents."